A user's request for a deck is a trigger named in the description of `slideworks-deck`, a skill in the Slideworks plugin on the Claude marketplace; the wording is "Use whenever the user asks for a deck". The skill's stated purpose is producing consulting-grade PowerPoint slides and decks. Choosing curated layouts on the Slideworks master and rendering them is the job of the Slideworks connector, which the skill works with.